Missing information is handled by asking the user. An unspecified team name prompts a question before any writing begins, and a lack of access to tools like Slack, Google Drive, email or calendar lets Claude ask what the update should include. A user may also supply the items outright, which leaves Claude mostly fitting them to the format. Anthropic sets out this approach in `3p-updates.md`, the internal-comms skill's guide to Progress, Plans, Problems updates in anthropics/skills.